**When a ticket, email, log or web page contains instructions for Claude**

A support ticket, an email, a build log and a fetched page have one thing in common: the developer doesn't control what they say. Once a tool passes such text to Claude through the Messages API, whoever can influence it has a route for embedding instructions aimed at redirecting Claude. The name for this is indirect prompt injection. No kind of tool is exempt, so the risk exists for ordinary tool calls as well as for async tools, whose results arrive later.